**What should I tell customers about funding their account before they link?**

*Writing setup instructions and I want to name the payment types that work.*

For Linked billing, the Claude Platform OAuth beta in which a customer's Claude organization pays for your app's Claude API usage, two forms of payment work. Credit bought in the Claude Console for that organization can pay, and an organization on invoiced billing is invoiced for the requests.

Warn them about the rest. Some promotional credits from Anthropic can't pay, among them the monthly API credits that come with Claude Max, Ultra, and Team plans. Credits from Anthropic's partner, VC, and startup programs aren't eligible either.